**Two threads, same channel, same repo. Do they share an environment?**

No. In Claude Tag, two Slack threads are two sessions, and each session has a sandbox of its own. A sandbox is the isolated environment where Claude does the work, and each one comes with a standard set of preinstalled tools. The two threads in your example run separately even though the channel and the repository match.

When a repository depends on a tool outside the standard set, put the install commands in the repository's `CLAUDE.md`. That file reaches every session working in the repository, and Claude runs the commands when its work calls for them.